**Q: I finished my skill and want to share it. I figure I'll drop a README.md into the skill folder and push it to GitHub. Good plan?**

GitHub is the right place, but the README should go elsewhere. Anthropic's "The Complete Guide to Building Skills for Claude" says that the skill folder should not contain a README.md. The README is for human visitors and is separate from the skill folder.

The guide's recommended starting point is to host the skill on GitHub in a public repo. The repo should have a clear README with installation instructions, along with example usage and screenshots.